An online shop selling kitchen appliances has a chat window that can say whether a blender is in stock and little else. Its owner notices that shoppers then email her to change an order, swap an item or ask how a product works.

Anthropic used a closely similar case in its announcement of September 28, 2023, to illustrate Agents for Amazon Bedrock, a feature then in preview that orchestrates and performs API calls using AWS Lambda functions. In Anthropic's example, an e-commerce app offers a chat assistant built with Claude. With the feature, the assistant can go beyond just querying product inventory: it can help customers update their orders, make exchanges, and look up relevant user manuals. Those three tasks line up with the emails the owner receives. They are possible because the feature lets Claude look up information and take actions to fulfill requests.